**Printing `event.content` from a Claude Managed Agents stream gives me blocks instead of a string. How do I show just the words?**

The `content` of an `agent.message` event is a sequence of blocks, so loop over it, keep the blocks whose `type` is `"text"`, and print their `text`. With the Python SDK:

```python
with client.beta.sessions.events.stream(session_id=session.id) as stream:
    for event in stream:
        if event.type == "agent.message":
            for block in event.content:
                if block.type == "text":
                    print(block.text, end="", flush=True)
```

The `end=""` argument avoids an added newline after each block, and `flush=True` puts the text on screen immediately. Open the stream before you send the `user.message`, because it delivers only events that occur after it opens.